Five minutes after the last response that the API stored is the point at which an application should expect a conversation held by the Claude Messages API to expire. One hour after last use is the outer bound, by which time the API has deleted it. Both figures apply to message threads, the beta feature that lets later requests send only new messages, and the application keeps the whole conversation itself because threads are this short-lived.